# Migration guide: habits to change when a tool loop goes async

A conventional Claude API tool loop picks up shortcuts that break once async tools are added. With async tools, available on supporting models for custom tools, the application sends a running result at once and a late result when the work is done. Declare the wait tool in `tools`, then revisit these four habits.

## Stopping at `end_turn`

*Before:* the loop exits when `stop_reason` is `end_turn`.
*After:* it exits when no async call is running. Claude can finish a turn with no tool call while work is still under way, and an early exit leaves that result unsent.

## Storing every response

*Before:* each response is appended to `messages`.
*After:* check whether a turn-ending response has zero blocks in `content`, and leave such a response out. No error warns about this mistake. The API accepts the empty response followed by a late result, but Claude might then call `wait` rather than report the result.

## Rebuilding `tools` and trimming history

*Before:* tools that are no longer needed are dropped from the request.
*After:* a tool that had an async call stays defined in every later request of the conversation, even when the call is over. Removing it yields a 400 error. Mid-conversation tool changes are how to stop further calls to it. While the call runs, it and all of its results also remain in `messages`.

## Starting work on every call

*Before:* each tool call launches a new job.
*After:* where a second run would cost money or change something, the handler returns the job that's already running, or its stored result. Claude occasionally, though rarely, calls the same tool again without using the late result.